Claude Haiku 4.5 supports reasoning: it can think through harder problems when a developer enables extended thinking with a token budget, meaning an allowance of tokens for that thinking. The difference from Claude Opus and Claude Sonnet is that Haiku does not decide on its own how much reasoning a request needs. Its reasoning depends on the developer enabling extended thinking and supplying the budget.